Claude Fable 5 and Claude Mythos 5 already keep adaptive thinking always on, so a migration from either to Claude Fable 5.2 has one of two Messages API rules to handle: forced tool use through `tool_choice` isn't supported. Claude Opus 5 and earlier Claude Opus models are further away, and both rules (always-on adaptive thinking, no forced tool use) are breaking changes for them. Neither rule is new for code coming from Claude Fable 5.1, Claude Mythos 5.1, Claude Opus 5.6 or Claude Opus 5.5.